**Q: Who looks after an enterprise agent once the builders move on?**

A named owner does. In step 13 (Maintain the agent) of its playbook, Anthropic's forward deployed engineering team recommends naming that owner before the agent goes live. Usually it is the tech lead for the use case along with the SME (subject matter expert) lead. The owner keeps four things current: the runbooks, the eval suite that scores the agent on test cases, the prompts, and the rollback procedure. Keeping them up to date allows people other than the original build team to run and change the agent.